**Taking a user out of an RBAC group**

Removing someone from an RBAC (role-based access control) group needs two IDs, the group's and the user's, as the path DELETE /v1/organizations/rbac_groups/{rbac_group_id}/members/{user_id} shows. The URL puts the group first, but the Anthropic Python SDK call leads with `user_id` as a positional argument and accepts `rbac_group_id` only by keyword. The result is a `DeletedRBACGroupMember`, and the method is `client.organization.rbac_groups.members.remove(user_id, *, rbac_group_id)`.

```python
members_api = client.organization.rbac_groups.members
removed = members_api.remove(user_id, rbac_group_id=rbac_group_id)
```